**Briefing: what Sections 10.10 to 10.13 cover in Anthropic's clinical-trial-protocol skill**

The clinical-trial-protocol skill lives in Anthropic's anthropics/healthcare GitHub repository. Its operations step, the file `04-protocol-operations.md`, instructs Claude to write four consecutive subsections of a trial protocol, each with a target length:

- Section 10.10, Protocol Deviations, runs 30 lines.
- Section 10.11, Publication and Data Sharing Policy, runs 40 lines.
- Section 10.12, Conflict of Interest Policy, runs 30 lines.
- Section 10.13, Additional Considerations, runs 20-40 lines.

**Status of the output.** Any protocol that the skill produces is preliminary only. It does not constitute a determination or approval by FDA or by an institutional review board (IRB).

**Departures from the plan.** Section 10.10 opens with a definition: "Any departure from protocol procedures, inclusion/exclusion criteria, or good clinical practice." Such departures are managed by investigating the root cause, taking corrective action against recurrence, taking preventive action on potential deviations before they happen, and tracking deviation rates to identify systemic issues. Deviations classed as major may remove a participant from the per-protocol (PP) population used in analysis.

**Study-specific material.** Section 10.13 collects operational details that the rest of the protocol does not cover, such as biospecimen handling, imaging core lab procedures or centralized assessments. It also states any special equipment or facility requirements. Where emergency procedures are applicable, it includes 24/7 contact information for the study team, emergency unblinding procedures and the management of medical emergencies related to the intervention.